**Hit our org-wide Claude Code Review limit mid-month. Stuck until reset?**

Not necessarily. The monthly limit for the Claude Code Review service resets when the next billing period starts, but raising it lets reviews resume earlier. You change it at claude.ai/admin-settings/usage.

Two other things can also stop reviews, and both are handled on that page. If your organization's overall monthly spend limit for usage credits has run out, raise it there. If the usage credits balance is exhausted, add credits there. Code Review skips reviews when any one of the three runs out, so confirm that all of them have room for at least the expected cost of one review.